# Finding the right database address for a backup

A developer maintains a contract-drafting assistant on self-hosted Claude Managed Agents, deployed on Kubernetes. To back up the database from her laptop before an upgrade, she needs a connection string for `pg_dump`, and her configuration seems to hold more than one candidate.

The string comes from the server values file, `cma-server-values.yaml`. She should use `migrate.database.url` when it is set and fall back to `database.url` when it isn't.

Two edits prepare it for use. Any password comes out, because the command prompts for it; the default install keeps that password in the `cma-server-db` Secret. Any certificate path has to point at a copy on the machine running the backup, here her laptop. The edited string goes after `-d`:

```bash
set -o pipefail
PGSSLMODE=require pg_dump -d '<connection-string>' -Fc \
 | age -r "$(cat cma-backup.agepub)" -o cma_server-<old-version>.dump.age
```

`<old-version>` is the old release's number, and `cma-backup.agepub` is her public backup key.